Building a history of which scheduled tasks exist, who changed them, and when they were removed is not possible with Compliance API calls. A Claude Enterprise integration would need either a task endpoint or logged task events, and it has neither. Listing, retrieving, and deleting scheduled tasks are operations that no Compliance API endpoint performs, while a user's create, edit, and delete actions on a task go unrecorded in the Activity Feed.